`SDKERR_NO_PERMISSION`, when returned by `CanStartRawRecording()` in the Zoom Meeting SDK for Linux, signals that raw recording permission was denied to the bot. The Zoom plugin's Linux transcription bot guide lists three alternative fixes, and any one of them is enough. The bot can be made host or co-host, it can use a recording token from the Zoom REST API (the `meetingLocalRecordingJoinToken` operation), or the host can grant recording permission manually.